**A teammate sent me a screenshot of "How Claude participates" in claude.ai and asked me to automate it. No API field has that name. Which one is it?**

That label is `reply_mode`. The Claude Tag API (beta, Claude Enterprise only) exposes the same six settings that an organization owner edits in claude.ai at **Organization settings > Claude Tag**, but a channel's page there uses friendlier labels:

| Label on the channel's page | API setting |
| --- | --- |
| How Claude participates | `reply_mode` |
| How should Claude work in channels with guests | `guest_policy` |
| Environment | `environment_id` |
| Model | `model` |
| Channel instructions | `instructions` |
| Enable Claude Tag in this channel | `enabled` |

A field labeled just **Instructions** belongs to a Bundle and isn't one of these six.